**Q: Error 105035 in our Zoom Windows Meeting SDK app. It started after we added code signing to the build. Cause?**

Your signing step is most likely re-signing protected SDK files. The Zoom plugin's deployment guide in Anthropic's knowledge-work-plugins repository, based on Zoom Windows Meeting SDK v6.7.2.26830, names re-signed protected files as the cause of Error 105035. These files cannot be re-signed or given new digital signatures, and doing so also causes fatal errors. Leave these eight files out of code signing during build and deployment:

```
CptControl.exe
CptHost.exe
CptInstall.exe
CptService.exe
CptShare.dll
zzhost.dll
zzplugin.dll
aomhost64.exe
```